**Q: Checking my understanding before I turn this on: if I save a login for Claude's browser tasks and leave the settings alone, Claude still has to ask me before each sign-in, right?**

Right. Under the default for saved logins, the beta feature Anthropic announced for Claude's browser tasks on Dec 18, 2026, you approve each sign-in, and the saved password is locked with your passkey. That changes if you set a login to "Always allow". With that setting Claude can sign in without asking in most cases, and Anthropic holds the encryption key for that login and can open the password. Passkey locking with approval every time is what you get when you leave a login on the default.